Amazon Bedrock gave Braintrust access to Claude models inside the environment it already used. Emma Teng, the recruiting company's Head of AI and Data, said in Anthropic's case study, "Our overall tech stack is in the AWS environment. So being able to access Claude models in Amazon Bedrock was a great advantage." AWS stands for Amazon Web Services. The team found Claude easy to deploy and relied on AWS tools like CloudWatch for monitoring and troubleshooting.